Zoom OAuth errors 4702 and 4704 carry the messages "Invalid client." / "Invalid client secret." The OAuth error reference in the Zoom plugin for Claude groups the two codes in one row and gives these causes: the client ID does not match the authenticated client, the client ID or client secret was entered incorrectly, or the related app doesn't exist. Its guidance is to verify that the client ID and client secret are entered correctly in the header. If both prove correct, the next step is contacting Zoom for further assistance.